A small robotics lab signs tokens for its nightly jobs with a home-grown service. Nothing hosts its signing keys on the web, and Amara, who looks after it, has one key as a JWK (JSON Web Key) object in `key.json`.

She can hand that key to Anthropic directly when registering the service for workload identity federation with the Claude API's beta Create Federation Issuer endpoint. Setting `jwks` to `type: "inline"` with a `keys` array supplies the keys without any network fetch. The array holds JWK objects and needs at least one.

```bash
jq -n --slurpfile k key.json '{
  issuer_url: "https://tokens.lab.example",
  name: "lab-nightly",
  jwks: {type: "inline", keys: $k}
}' | curl https://api.anthropic.com/v1/organizations/federation_issuers \
    -H 'Content-Type: application/json' \
    -H 'anthropic-version: 2026-10-21' \
    -H "Authorization: Bearer $OAUTH_TOKEN" \
    -d @-
```

Here `$OAUTH_TOKEN` is an OAuth access token with the `org:admin` scope; an Admin API key is not accepted.